The engineers at a small game studio already keep several AWS named profiles on their laptops: one for builds, one for staging, and a new one for calling Claude through Amazon Bedrock. Hana, who handles IT, wants Claude Desktop on 3P to take its credentials from the new one.

She can do this with the managed-configuration key `inferenceBedrockProfile`, labeled "AWS profile name" in the app. This string key, available since version 1.2581.0, sets the AWS named profile to use for inference credentials. Hana enters the profile's name, for example `claude-inference`, as the value.

Set in an MDM profile or the local configuration file, the value needs no approval. When a bootstrap server delivers it, it applies only after the user approves, unless machine-scoped device management set that server's address; the `trustBootstrapDelivery` key overrides that default.